**OpenTelemetry GenAI semantic conventions in Claude spans**

The OpenTelemetry GenAI semantic conventions define the `gen_ai.*` attributes used on Claude's tracing spans. Claude SDK spans (emitted in your process) and Claude API spans (emitted on Anthropic's side) both follow them. A backend that understands `gen_ai.*` attributes therefore renders models, token counts and messages without custom mapping. Span names and attributes are the same across the official Claude SDKs, although they were in beta as of October 13, 2026 and can change between versions.